Five tools address deal support in one Claude marketplace connector. Finding opportunities maps to `deals_find-opportunities`, and getting buyer requirements and competitors maps to `deals_get-buyer-requirements` and `deals_get-competitors`. Deal tips have two tools, `deals_get-recent-deal-tips` in the plural and `deals_get-deal-tip` in the singular. The connector that provides them is Klue, which also gives access to competitive intelligence and win-loss data.